Orders in Square are fetched location by location, and a location ID is needed first. To find out which locations are available, Claude calls `make_api_request(service="locations", method="list")` and only afterwards retrieves each location's orders. This ordering is the Square-specific note in the content-strategy skill, the part of Anthropic's Small Business plugin that analyzes sales data to produce a 30-day content brief.